Chat exchanges and brief tool tasks, the kind of work found in customer support conversations, are well matched to a reduced effort level. A developer who has moved a support chatbot to Claude Haiku 5.5 for speed and wants the quickest replies that model can give should choose the effort level at which it runs fastest. For Claude Haiku 5.5, that level is `low`.